**Getting Claude Tag back without losing workspace data**

Removing the Claude app from a Slack workspace deletes that workspace's Claude data, so the common habit of uninstalling and then installing again is the wrong approach for Claude Tag. An admin whose workspace has gone silent because Slack revoked the app's authorization needs that authorization back and needs the data to stay. The method that does both skips the uninstall step: install the Claude app again, directly over the install that is already there.